Claude Platform's data residency feature lets a developer manage where data is processed and stored, through two independent settings: inference geo, for where model inference runs, and workspace geo, for data at rest and endpoint processing. The feature is not offered on every model. It is available on select models only, and older models return a 400 error when a request includes `inference_geo`. For data handling, data residency is eligible for HIPAA readiness and for zero data retention, although restrictions on zero data retention apply to Covered Models.